An agency that runs virtual summits keeps its agenda in an internal planning tool. Whenever a planner adds, edits or drops a talk there, the engineer, Yuki, wants the same change made in Zoom Events.

In Zoom Events these agenda items are handled through the session endpoints. The granular OAuth scopes reference, a file in the Zoom plugin in Anthropic's knowledge-work-plugins repository, assigns each core session endpoint a separate scope, the permission string for that endpoint:

| Endpoint | Scope |
|---|---|
| List sessions | `zoom_events:read:list_sessions` |
| Get the session information | `zoom_events:read:session` |
| Create a session | `zoom_events:write:session` |
| Update a session | `zoom_events:update:session` |
| Delete a session | `zoom_events:delete:session` |

Every one is also available with `:admin` at the end. Creating uses `write` and editing uses `update`, so Yuki's sync needs both, plus `delete` for dropped talks.